Blocking a directory connector for an organization does not require that a member asked for it first. Through the Claude API, sending `POST` to `/v1/organizations/connector_request_blocks/{directory_connector_id}` puts the block in place for that one connector. To let members request the connector once more, the organization sends `DELETE` to the same path. The block is called a Connector Request Block, and both calls are beta Organization endpoints.